`disableAutoUpdates` is the key an administrator uses to turn off automatic updates for Claude Desktop. In a Claude Enterprise organization with the HIPAA configuration, it changes the **Update required** dialog that members see on a version older than the minimum: the dialog tells them to ask their administrator. The administrator then deploys each new version with a device management tool. Once the newer version is on the device, the dialog has an **Update now** button instead on macOS, and on Windows where Claude Desktop was installed from the `.msix` package.